When an asset-comps analysis reports that a drug reached a given responder rate against placebo, Claude is meant to turn those words themselves into a link pointing at the PubMed record. The same pattern holds for every factual claim: descriptive text in square brackets, then the URL in parentheses, written as `[descriptive claim text](source_url)`. This inline markdown format is prescribed by the writing style guide at `asset-comps/references/04-writing-style.md` in Anthropic's GitHub repository anthropics/life-sciences.